**Q: How is the comparison table laid out in the Claude for Manufacturing trade-study-report skill, and what's in a cell?**

Options are the rows and criteria are the columns. Each cell shows the raw score, the normalized score and, for the winning combination of weights, the contribution to the total. The table also gives the weighted total for each option, ranked. Every score has its origin cited, following the skill's `matrix-and-scoring.md` reference. Only options that meet every hard requirement belong in the ranked comparison; the skill reports disqualified options in a separate constraint compliance summary, each with the requirement that it violated.